Checking which pipeline or revenue HubSpot credits to a campaign calls for an audit of attribution, including both sourced and influenced reporting. The Claude marketplace plugin HubSpot Skills - Automations.app includes an Agent Skill for this job. Its listed scope is to audit HubSpot campaign attribution, the sourced and influenced reports, and the credited pipeline or revenue, and its name is hubspot-campaign-attribution.